**System-role message as a substitute for a prompt rewrite**

The system-role message below goes inside the `messages` array of a Claude API request:

```json
{"role": "system", "content": "..."}
```

It is the cache-preserving replacement for rewriting the top-level system prompt, an edit that invalidates the system and messages tiers of the prompt cache. Sitting after the cached prefix, the message leaves that prefix unchanged. It requires no beta header. The models that support it are Claude Opus 4.8, 5, 5.5 and 5.6, Claude Fable 5, 5.1 and 5.2, Claude Mythos 5, 5.1 and 5.2, Claude Sonnet 5.5 and 5.6, and Claude Haiku 5.5.